**Q: I was told the model catalog lets Anthropic add models to our Claude Desktop on 3P picker remotely. True?**

No. In Claude Desktop on 3P (third-party), Anthropic's model catalog never changes which models people can use. It provides picker metadata: names, descriptions and effort options.

It does have one further role. On the Claude API, also on AWS or Google Cloud, when `inferenceModels` (the key that lists models for the picker) is not set, the catalog names the default model. Setting `modelCatalogEnabled` (since version 2.110.0) to `false` stops the catalog request, and the copy bundled with the app names the default instead. When you set `inferenceModels`, its first entry is the default model.